Amara maintains an admin dashboard that her agency deploys for several clients. It turns each Anthropic organization member's role into a colored badge, and members at one client show a blank badge because her lookup table covers only admins, developers and ordinary users.

Users returned by the Claude API's beta List Users endpoint, `GET /v1/organizations/users`, carry a `role` field of type `BetaOrganizationRole`. It takes one of nine values: `admin`, `billing`, `claude_code_user`, `developer`, `managed`, `membership_admin`, `owner`, `primary_owner` or `user`. A lookup table with all nine gives every member a badge.

Filtering is narrower than this list. The endpoint's `roles[]` query parameter accepts `user`, `developer`, `billing`, `admin` and `claude_code_user` for Console and API organizations, and `user`, `owner`, `primary_owner`, `membership_admin` and `managed` for Claude Enterprise organizations.